**Compaction while an async call is in flight**

Three Messages API features meet in long Claude agent loops. A message thread (beta, header `message-threads-2026-08-12`) stores the conversation on the server for a short time. Compaction at a token threshold, requested with the `compact_20260112` edit, places `compaction` blocks in the conversation, and a thread allows only one form of that edit. Async tools let a call keep running across turns, with its output arriving afterward as a late result.

A slow call can collide with a thread in two ways. The first is expiry: a call that takes minutes can outlast the thread, so the continue request with its late result returns a 404 and the conversation must be replayed from the application's own copy.

The second collision applies to a thread that sends `compact_20260112`. Suppose a `compaction` block appears while a call is still running. The application then leaves the thread. It sends the full conversation with no `thread` field while still sending the `compact_20260112` edit. The messages that came before the block stay in the request, and the block is passed back after them.

Returning to a thread requires a later `compaction` block that passes two tests: it has a summary, and no call is running at it.

| Later `compaction` block | Next step |
|---|---|
| Has a summary, a call is still running | Continue without `thread` |
| No summary | Continue without `thread` |
| Has a summary, no call running | Start the next thread from that block alone |

In the last row, the new thread's starting point is that block by itself, without the messages that preceded it.